# Scenario: deciding the next step after a Claude Agent SDK run

A Python service runs an agent that fixes failing tests, and it must choose what to do when each run ends. The closing `ResultMessage` supplies the evidence.

The first field to read for the model's side of the story is `stop_reason`, typed `str | None` in Python and `string | null` in TypeScript:

```python
from claude_agent_sdk import ResultMessage

def why_stopped(message: ResultMessage) -> str:
    if message.stop_reason == "refusal":
        return "declined"
    if message.stop_reason == "max_tokens":
        return "output token limit reached"
    if message.stop_reason == "end_turn":
        return "finished normally"
    return "other or missing"
```

These three values are the common ones, and TypeScript tests for a refusal with `stop_reason === "refusal"`. When the loop itself produces an error result, the field reflects the last assistant response before the end. After a session crash, the result synthesized by Claude Code has a null value there.

If the fix is half done and the approach is sound, the service resumes the session. Everything from the earlier turns comes back, including the files the agent read, its analysis and the actions it took. If the team wants to test a different fix, the service forks instead, which opens a branch and leaves the original session unmodified.

For spending, the service reads `model_usage` (`modelUsage` in TypeScript), because `usage` accounts for the main agent loop alone and not the whole tree. It checks the value for `None` first. A helper agent that merely reads files and lists directories runs with `effort` set to `"low"`, on a model that supports the parameter, to lower token usage and cost.